A container that you start for each session is a sandbox option in self-hosted Claude Managed Agents, and it exchanges files through a mount. Stage the session's files in a directory, then mount that directory as the working directory, which is where the agent keeps its files. Once the container exits, collect the files.